An inconclusive preserved-thinking replay can mean that your enforcement setting never arrived. The Claude Messages API lists a failed thinking block as `thinking_mismatch_allowed` only on requests that leave `thinking.block_binding.prefix_mismatch_behavior` unset; once the field is `"error"` or `"drop_block"` (beta header `thinking-binding-controls-2026-08-01`), that entry type is never returned. Receiving it after sending the field points to something removing the field en route. That is how `drop_block_probe.py` reads it: the script sets the field on every request, so it treats the affected turn as not evaluated and the run as inconclusive.